**My teammate wants our security sweep to process only plugins with a fresh `updated_at`. I feel uneasy but can't say why. Help me argue?**

There are two solid arguments. First, in the Claude Enterprise Plugins API a change to `content_scan` (the scan result) alone does not move `updated_at`, so a verdict that arrives late would slip past the filter. Second, a plugin removed by a Git synchronization or an account deletion disappears with no event, and only the full list shows that it is gone.

The nightly job should page through `GET /v1/organizations/plugins?limit=100` until `next_page` is `null`. On every run, it reads `content_scan` and `reach` (how far a version reaches on members' machines and beyond) for every plugin in that list.